Every candidate supplier carries a "not confirmed approved" flag when the plant's approved supplier table cannot be read. The names then come solely from vendor records in the ERP system. Should that source be missing too, the buyer supplies the names, and those suppliers are labelled identically. Claude applies this order of fallbacks when it runs `supplier-quote-request`, the Claude for Manufacturing plugin's skill for requesting quotes from suppliers.